Lift-status checks at a ski resort run from a webhook handler: when the session reports that it has paused, the handler executes whatever calls are listed. Since the agent began multitasking, some checks never fire and others fire twice.

That design doesn't suit a Claude Managed Agents session (beta, header `managed-agents-2026-04-01`) with async tools, the setting under which an agent keeps working while tool calls run. Other work holds the session in `running`, so a `session.status_idle` event or a webhook for a given call might never come. An idle event that does arrive can list a call that the client has already started.

The fix is to keep an event stream open and act on each call's own event, such as `agent.custom_tool_use`. The client should run every call only once, however many idle events name it.